Sofia, a site reliability engineer, adds a line to her Claude Code plugin command that should run a shell script. The script works when she runs it herself, yet inside the command it fails, and she cannot see why.

According to the examples in the plugin-dev plugin's command-development skill (anthropics/claude-plugins-official), a bash execution such as the one below will fail without Bash permission:

```markdown
!`bash script.sh`
```

The fix is to declare the tool in the command's YAML frontmatter, the settings block between `---` lines at the top of the file, using the `allowed-tools` field:

```markdown
---
allowed-tools: Bash(*)
---
!`bash ${CLAUDE_PLUGIN_ROOT}/scripts/script.sh`
```

The corrected version also locates the script through `${CLAUDE_PLUGIN_ROOT}`, the variable for the plugin's path. The skill lists forgetting to allow required tools as one of four common mistakes in plugin commands.